When a Claude Team or Enterprise organization wants Claude to install software packages from approved package managers such as npm, PyPI and GitHub, without opening wider internet access, a middle setting is available. It trades some capability for security, so certain advanced features may be limited. In Organization settings > Capabilities, this level for code execution and file creation is "Allow network egress to package managers only".